`items.auto_raise.expires_at` is a String in the Anthropic Terraform provider's `anthropic_effective_spend_limits` data source. It gives the RFC 3339 datetime at which an automatic raise of a spend limit expires, which is the start of the limit's next period. The value can lie in the past, since the limit keeps the raised amount until Anthropic reverts it some time later.

```hcl
data "anthropic_effective_spend_limits" "all" {}

output "raise_expiry" {
  value = [for row in data.anthropic_effective_spend_limits.all.items : try(row.auto_raise.expires_at, null)]
}
```